**Console settings stop applying after `/login`**

After running `/login`, a developer's Claude Code terminal session can start obeying the gateway's settings and ignoring every Enterprise Admin Console setting. Before that login, any provider set by the developer or the computer remains active. Computers that list the organization in the managed setting `forceLoginOrgUUID` behave differently: no gateway sign-in happens, and prompts are refused unless a provider or `ANTHROPIC_BASE_URL` was set by the developer or the computer. All of this describes one setup, which has no identity provider, uses **Interactive sign-in**, and has the **Gateway-managed Claude Code** switch turned on.